**`anthropic` crate versions 0.0.9 and below**

Versions 0.0.9 and below of the `anthropic` Rust crate are a community-built SDK created by Abdelhamid Bakhta (@AbdelStark on GitHub), who served the Rust community before Anthropic published its own library. Bakhta passed the crate name on to Anthropic. From version 0.1.0 onward, the name refers to the Anthropic SDK for Rust, a public beta that Anthropic develops and maintains and whose API differs from the 0.0.x releases.